Readers looking for the Agent Skills spec, or for official example skills, will not find them among the DevRel team's as-is skills in anthropics/claude-code-playground. The skills README of that unofficial playground, maintained by Anthropic DevRel, points elsewhere for both. It names the GitHub repository anthropics/skills, at https://github.com/anthropics/skills, as the home of the spec and of the official examples.